**MCP App widget: where do I hook in to read my server's ordering key, before or after connect?**

Before. In the supersession pattern, where older copies of a widget in a Claude conversation disable themselves, you register the `toolresult` listener first and then call `await app.connect()`. The host delivers the tool result shortly after `connect()` resolves. This TypeScript uses an `App` from `@modelcontextprotocol/ext-apps`:

```ts
type CartResult = { items?: string[]; createdAt?: number; seq?: number };
let keyFinalized = false;
let orderKey: number | undefined;
let seq: number | undefined;

app.addEventListener("toolresult", (params) => {
  const sc = params.structuredContent as CartResult | undefined;
  if (sc && Number.isFinite(sc.createdAt)) {
    orderKey = sc.createdAt;
    seq = Number.isFinite(sc.seq) ? sc.seq : undefined;
    keyFinalized = true;
    announce();
  }
});

await app.connect();
```

A finite `createdAt` triggers everything: it becomes `orderKey`, `seq` is kept only if finite, and `keyFinalized` turns true. `announce()` is your own function that broadcasts the key to sibling widgets over a `BroadcastChannel`.